**I always tell people that disabling telemetry in Claude Desktop on third-party (3P) does nothing until everyone restarts the app. Still true?**

Not in Claude Desktop 20.24353.0 or later. On those versions, when you set `disableEssentialTelemetry` (crash, error, and performance reporting) or `disableNonessentialTelemetry` (product analytics) to `true`, an app that is open stops sending that category shortly after its next configuration check. It doesn't wait for a restart. `disableNonessentialTelemetry` also reaches Claude Code sessions that are already running on the device.

Users will still see the app ask them to restart, so that prompt isn't a sign that the open app is still sending the category. The early stop applies to setting a key to `true`.